Claude Platform on AWS keeps workspace content (prompts, outputs, files, Skills, batches and the like) on AWS infrastructure that Anthropic uses, and the same goes for request processing and model inference. Workspaces created before September 18, 2026, 00:00 UTC are an exception, since Anthropic might process their requests, store their data and run their inference outside AWS. Subservices might change without notice for older and newer workspaces alike. Setting `inference_geo` on a request pins its inference to a specific geography.